**Q: Classifier refusal on Fable 5.2. Retry where?**

On a different Claude model. That's the fallback pattern Anthropic points developers to when they build on Claude Fable 5.2 (`claude-fable-5-2`): handle the classifier refusal in your application, then retry the request on another Claude model. In practice, your code needs two parts, one that handles the refusal and one that sends the retry to the fallback model you've chosen. The Claude Platform page titled Refusals and fallback covers both the handling and the retry, so follow it for the specifics when you write that branch of your application.